Captions for a pottery shop's product photos need only a little thought, so the shop's developer gave Claude Sonnet 4.6 (`claude-sonnet-4-6`) a 300-token allowance for reasoning. No caption came back. The Claude API returned a 400 `invalid_request_error` instead:

```text
thinking.enabled.budget_tokens: Input should be greater than or equal to 1024
```

That allowance is `budget_tokens`, the fixed thinking budget of extended thinking, a deprecated setting for earlier models. The API enforces a minimum of 1,024, and 300 falls under it. Setting the value to 1,024 or higher resolves the error:

```json
{
  "max_tokens": 2000,
  "thinking": {"type": "enabled", "budget_tokens": 1024}
}
```

The example keeps `max_tokens` above the budget, since without interleaved thinking the budget also has to be smaller than `max_tokens`.